**If one of my ten `initial_events` is malformed, does Claude Managed Agents create the session with the nine good ones? Do I need cleanup logic for half-seeded sessions?**

It doesn't, and a validation failure leaves nothing to clean up. Claude Managed Agents (beta) validates `initial_events`, the events sent along with a session create request, on an all-or-nothing basis. One event failing validation causes the entire request to be rejected, and no session is created.

In your example, the nine valid events don't end up in a partially seeded session, because no session comes into existence. Correct the invalid event and submit the create request again with the full list.